**A limit that worked for easy prompts truncates the difficult ones**

An application sized its output limit by measuring typical answers, and simple prompts finish cleanly while hard ones end mid-sentence. On the Claude API, reasoning draws from the same allowance as the visible reply, so a hard request with lengthy thinking leaves less room for text. The confirmation is a `stop_reason` equal to `max_tokens`. Where the request benefits from that reasoning, increase the `max_tokens` parameter.